By habit, a port authority's developer creates every encryption key in the team's usual AWS region. An internal berth-scheduling assistant is next, and its workspace doesn't exist yet, so the habit should wait.

With Enterprise Frontier Safeguards (EFS), a beta on Claude Platform on AWS, your own key is called a customer-managed key, and it must be made in AWS KMS in the workspace's region. The order is:

1. Create the workspace, because the sample key policy in Anthropic's guide needs the workspace's compartment ID.
2. Create the key in AWS KMS, in that workspace's region.
3. Register it under **Encryption keys** in the **Organization** view of the Claude Console's Data retention page.
4. Select it under **Encryption key** for the workspace, which is possible only once it's created and registered.

The key is optional, and attaching it is permanent.